**Q: Self-managed GitLab, Claude org plugin marketplace. Connection test dies at "Reach host." Ideas?**

Check network reachability. For an organization plugin marketplace on Claude Team or Enterprise plans, a self-managed GitLab instance must be reachable from the public internet over HTTPS, and your firewall must allow Anthropic's outbound IP addresses.

Confirm both when the test shows messages such as "The hostname couldn't be resolved," "The connection was refused," or "GitLab didn't respond in time." Run the same checks if adding a marketplace on the instance fails with a generic error.

One message points elsewhere: "A secure connection couldn't be established" usually means that the CA certificate is missing or wrong.